Scheduling a task in Claude Cowork puts a recurring deliverable on a cadence. The starting point is a piece of work that a user already has to produce again and again, which is then set up as a scheduled task. The Claude Academy course "Introduction to Claude Cowork" lists this among the exercises that a learner can pick to try during the week after finishing.